"Webhooks: Missing Events or Duplicates" is the entry in the Zoom plugin's phone reference for expected Zoom Phone call events that never arrive and missed-call events delivered more than once. It says to acknowledge webhooks quickly with `200`/`204` and process them asynchronously, to implement idempotency keyed by event ID or call identifiers, and to expect retries and occasional ordering variance. Before blaming delivery, validate the event subscription scope and verify the webhook logs. The Zoom plugin is a partner-built Claude plugin in anthropics/knowledge-work-plugins.